**To give my agent a third helper, can I send just the newcomer in `predefined_agents`?**

No, that would leave the newcomer as the only entry. In Claude Managed Agents (beta), `predefined_agents` is the list of other agents found inside `subagents` or `workflows`. When both the stored `multiagent` block and your update use the `multiagent_20261001` type, settings you omit keep their stored values, but a `predefined_agents` list that you do send replaces the stored list outright. Include all three agents in the request. Also keep in mind that an update including the list sets the referenced versions again, so any entry that omits `version` is set to that agent's latest version at that moment.